**An MCP tunnel client that repeats `relay authenticated`**

A tunnel client in a Claude Enterprise MCP tunnel stack that waits while logging `relay authenticated` over and over may have been refused at the tunnel's limit. The evidence sits near the start of the wait, roughly within its first minute, so leave `--since` off when reading the client's log. The line to find is `relay reports this tunnel at capacity`. Helm installs can ignore an old copy of it if the pod that logged it shows `2/2` in the `READY` column.